A PHP call to `$client->beta->messages->create()` goes back to `$client->messages->create()` as beta headers that a newer Claude model doesn't require are cleared out. Other SDKs follow the same pattern. C# moves from `client.Beta.Messages.Create()` to `client.Messages.Create()`, Java from `client.beta().messages().create()` to `client.messages().create()`, and Go from `client.Beta.Messages.New()` to `client.Messages.New()`. Likewise, `client.beta.messages.create()` turns into `client.messages.create()`. The switch from beta to standard method is part of beta header cleanup in `/claude-api migrate`, from the `claude-api` Agent Skill.